When a question calls for official MongoDB documentation or expert guidance, a Claude user can have that material queried directly from the assistant knowledge base. This ability belongs to the MongoDB Atlas plugin, which lists "Search MongoDB knowledge" as one of its five key features. The other four cover querying and managing data, managing Atlas infrastructure, optimizing performance and building streaming pipelines.